`STREAM_CLOSE_REQ` is the message that a backend sends over the signaling socket of Zoom Realtime Media Streams (RTMS) when it wants to terminate a stream cleanly. After sending it, the backend waits for `STREAM_CLOSE_RESP`. The zoom-rtms skill in the partner-built Zoom plugin of anthropics/knowledge-work-plugins describes this exchange as a graceful client-initiated shutdown and dates it to the March 2026 RTMS protocol changes.